**Q: We learned on Claude Opus 5.5 that thinking blocks from Claude Sonnet 5.6 are unreadable to it. I assume Claude Opus 5.6 has the same limit?**

That limit is specific to Claude Opus 5.5. Thinking blocks are the parts of a response that carry the model's reasoning, and Claude Opus 5.6 reads the ones produced by Claude Sonnet 5.6, Claude Fable 5.2, and Claude Mythos 5.2. Claude Opus 5.5 can't read blocks from those three models.

As a result, a conversation keeps its reasoning when it moves to Claude Opus 5.6 from any of the three, or from Claude Opus 5.5. The reverse direction differs: Claude Opus 5.6's own blocks don't carry over, and the API drops them from requests to other models.